Preparing a talk for her company's annual gathering, a chief executive wants to set a date by which staff will be directing AI helpers, and she looks for a leader whose forecast has already been tested. Dan Galperin, CEO and Co-founder of the healthcare software company League, recounted his in Anthropic's customer Q&A with League. He called what was released in December "a massive step function in the ability to agentically create and solve problems"; his colleague Signy Roland named Opus 4.5 as coming out that month. At League's company conference in January, Galperin said he expected everyone on the team to be a manager of agents by mid-year. By his account it happened much sooner than that, around March.